**Decision Guide: How an Investigator Routes an Adverse Event in a Drug Trial**

These questions follow Sections 8.3.5 and 8.3.6 of the FDA clinical protocol template in Anthropic's clinical-trial-protocol skill, which rest on 21 CFR 312.64(b).

**1. Is the event serious?** The template treats an adverse event as a serious adverse event (SAE) for reporting when the principal investigator (PI) or a Sub-investigator considers it serious, or when it meets the definition in Section 8.3.2, Definition of Serious Adverse Events. If the event is nonserious, the investigator must record it and report it to the sponsor on the timetable that the protocol specifies.

**2. Is the serious event a study endpoint?** If it is not, the investigator must report it to the sponsor immediately. Believing that the drug played no part does not remove the duty, and neither does the event's being listed in the protocol or the investigator brochure. The report must include an assessment of whether there is a reasonable possibility that the drug caused the event.

**3. If it is an endpoint, does evidence point to the drug?** An SAE that is also a study endpoint, such as all-cause mortality, must be reported in accordance with the protocol. The exception arises when evidence suggests a causal relationship between the drug and the event, as with a death from anaphylaxis. The investigator must then report the event to the sponsor immediately.

**4. Does the study have a Data Coordinating Center (DCC)?** If one exists, the template says that generally an event identified as serious in step 1 must be submitted to the DCC on an SAE form.